Raw events, tool statistics, mounted resources, per-thread figures and session details for a Claude Managed Agents session are each one tab away in the Console session viewer, which only Developers and Admins can open. The five tabs are labeled **Session**, **Events**, **Tools**, **Resources** and **Threads**. They share one side panel, toggled with the `d` key and called the Inspector.